`add_duration_to_datetime` is a Python tool function supplied in Claude Academy's "Claude with Amazon Bedrock" course. It performs date arithmetic for various time units, with branches for units such as "seconds", "days" and "months". The course's reminder project offers it as a tool because Claude isn't perfect at adding a duration to a date and time. The project's routing function, `run_tool`, calls it with this branch:

```python
    elif tool_name == "add_duration_to_datetime":
        return add_duration_to_datetime(**tool_input)
```